**Runbook: an Entra token used with the Claude API has leaked**

*Applies to:* Azure Kubernetes Service (AKS) pods that use Entra Workload Identity and exchange Microsoft Entra tokens for Anthropic access tokens through Workload Identity Federation.

**Action.** Disable the federation rule. The rule is the Anthropic record that matches a token's claims and targets a service account. A typical AKS rule for v2.0 tokens looks like this:

```json
{
  "name": "azure-inference-worker",
  "issuer_id": "fdis_...",
  "match": {
    "audience": "<APP_ID>",
    "claims": {
      "oid": "9f8e7d6c-1a2b-3c4d-5e6f-...",
      "tid": "<TENANT_ID>"
    }
  },
  "target": {
    "type": "service_account",
    "service_account_id": "svac_..."
  },
  "workspace_id": "wrkspc_...",
  "oauth_scope": "workspace:developer",
  "token_lifetime_seconds": 600
}
```

**Check the match.** The `oid` claim is the managed identity's object ID and `tid` is the tenant ID. Matching `oid` tightly limits which identities are able to exchange a token.

**Check the accepted lifetime.** The federation issuer's `max_jwt_lifetime_seconds` caps how long-lived an Entra token Anthropic accepts. The longer the accepted lifetime, the longer a leaked Entra token remains exchangeable. A tenant that runs managed identity workloads alongside its AKS pods uses `86400`, the value that covers both paths, so it carries this trade-off.

**Read the right field.** The `600` in `token_lifetime_seconds` says nothing about how long the leaked Entra token is valid. It governs the Anthropic access token that an exchange returns, which the Anthropic SDK renews without application code.